# Decision guide: single session, subagents, cross-session messaging or an agent team

Claude Code offers several ways to organize work. An agent team, in which a lead session coordinates independent Claude Code instances called teammates, is experimental and disabled by default. Check the lighter options before setting one up.

| Your situation | Choose |
| :- | :- |
| Steps run in sequence, edits touch the same file, or the work has many dependencies | A single session or subagents |
| You need quick, focused workers and only the result matters | Subagents |
| You run separate sessions yourself and want findings passed between them | Cross-session messaging |
| Workers must share findings, challenge each other and coordinate on their own | An agent team |

Subagents operate within a single session. Their token cost is lower because their results are summarized back to the main context. Cross-session messaging lets Claude carry findings from one of your sessions to another with no team involved.

A team costs more. Every teammate is a separate Claude instance, so a team consumes significantly more tokens than a single session, and it adds coordination overhead. Teams work best when the teammates can operate independently.

Ask whether parallel exploration adds real value to the job. The strongest cases are a research or review task with several aspects to examine, a new module or feature that splits into separately owned pieces, a bug with several plausible causes to test at the same time, and a change that crosses frontend, backend and tests.

As an illustration, a refactor confined to one file belongs in a single session or with subagents. An intermittent failure with three competing explanations suits a team, with one theory per teammate.